On her first week as a sales development representative, Aisha is given Claude with a connection to her company's business data provider. She asks a colleague which commands she has to memorize.

For the ZoomInfo plugin, the method is to describe the go-to-market outcome she wants; Claude then selects the best-fitting skill and tools. A skill here is a pre-built chain of ZoomInfo tools. The plugin's listing in the Claude plugin marketplace offers sample prompts written as ordinary sentences:

- "Build a list of VPs of Engineering at Series B startups in NYC with 50-200 employees."
- "Find companies like Snowflake and rank the best-fit accounts."
- "Size the TAM for mid-market fintech in North America."

TAM means total addressable market. Each prompt names a result and leaves out any tool or skill name, so Aisha can phrase her own requests the same way.